# Request ticket: what the Vault team must supply for a Kubernetes deployment

**From:** platform engineering
**To:** the HashiCorp Vault administrators

Our self-hosted Claude Managed Agents server runs on Kubernetes without `secret_store.type`. That setting has no default, so the server's vault credentials currently sit in its database. It accepts `aws_secrets_manager`, `gcp_secret_manager`, `azure_key_vault`, or `hashicorp_vault`, and we want the last one. Please answer these items.

1. **Address.** Send the Vault server's URL for `secret_store.address`. The setting is required and takes an `https://` URL.
2. **Engine path.** The server uses a KV version 2 secrets engine. It assumes the path `secret` unless we set `secret_store.mount`.
3. **Name prefix.** Approve `cma/` as `secret_store.prefix`. Every secret that the server creates starts with it, and for Vault it must end with `/`.
4. **Certificate authority.** If we need one, send a PEM file with the authority that signed Vault's certificate, for `secret_store.ca_cert_file`.
5. **Namespace.** On Vault Enterprise, name the namespace for `secret_store.namespace`. The mount and the login method both live in it.
6. **Role.** Create a Vault role for the `kubernetes` login and bind it to the server's service account.
7. **Login path.** Tell us where Vault mounts the Kubernetes login method. `secret_store.kubernetes.mount_path` defaults to `kubernetes`, just as `secret_store.approle.mount_path` defaults to `approle` for AppRole.

At every login, the server presents the service account token found at `secret_store.kubernetes.service_account_token_file`. We plan to keep its default, `/var/run/secrets/kubernetes.io/serviceaccount/token`.

If all defaults hold, we will add this block to the `server.config` value of the server Helm chart:

```yaml
secret_store:
  type: hashicorp_vault
  prefix: cma/
  address: https://vault.example.com
  kubernetes:
    role: cma-server
```